For tidiness, an engineer at a marketing-copy platform put conversation copies in one cloud bucket and safety material in another. His script created the Enterprise Frontier Safeguards (EFS) workspace through the Claude Platform Admin API with a different bucket in each storage field. Now the files he expected aren't showing up.

The split is a known cause. When `safeguards_storage` and `transcripts_storage` point at different buckets, Transcripts and Safety Cases might never be delivered. Transcripts are readable copies of prompts and responses.

The intended configuration uses a single bucket for both fields. In the Claude Console, the equivalent is choosing the same bucket for both storage settings when creating the workspace. That bucket must also be able to receive Transcripts and Safety Cases. Without such a bucket, the company gets no Safety Cases for requests carrying a user profile ID.